`/schedule` creates a recurring task in Claude Cowork. Type it in the prompt, or open Scheduled in the Cowork sidebar. This example watches an analytics request channel:

```
/schedule Every hour, check #analytics-requests for new questions, run /write-query on each one, and write the draft answer to Analytics/Inbox/<thread-id>.md for me to review before it goes back.
```

The task runs the `/write-query` skill on each new question and saves a draft answer, which a person reviews before it is returned to the asker.